**`filter[]` on List User Activity**

The `filter[]` query parameter scopes results from `GET /v1/organizations/analytics/users`, the beta List User Activity endpoint of the Claude API (Claude Enterprise plan, `read:analytics` scope). Each entry has the form `dimension:value`, and the supported dimensions are `project_id`, `rbac_group_id` and `user_id`. Repeated entries are combined with OR inside one dimension and with AND across dimensions. A request may carry at most 100 entries, and an unsupported dimension returns 400. A `project_id` filter cannot be combined with an `rbac_group_id` filter.

```http
GET /v1/organizations/analytics/users?filter[]=rbac_group_id:{id}
```